**How the Claude Enterprise Analytics API defines a session**

The Claude Enterprise Analytics API divides activity in Chat and Cowork unified between ordinary chat and sessions. In the List User Activity endpoint, the division appears as two objects inside `chat_cowork_unified_metrics`, named `chat` and `sessions`. The rule that separates them changed with an announcement on November 20, 2026.

Under the new rule, a session depends on what Claude does in the chat. It begins the first time on a UTC day that Claude successfully runs a Bash command, creates a file, or edits a file, and it lasts until that UTC day ends. The previous rule depended on where the chat ran. Once a chat moved into a Cowork cloud session, which is a sandbox where Claude runs code, it counted as a session, including on later days. Uploading some types of files could trigger that move.

Messages follow the new boundary: those sent before the session starts count in `chat`, and those sent after count in `sessions`. `message_count` can therefore rise or fall in either object. In most chats, `connectors_used_count` and `distinct_connectors_used_count` divide the same way, and the sum of each across the two objects can be higher or lower than before.

The two distinct counts move as well. `sessions.distinct_session_count` can be higher, although it can be lower for some users. `chat.distinct_conversation_count` can be higher, because a chat is counted there on every day that it receives a message, including a message that counts in `sessions`.

Both rules can be in effect at once. The change arrives gradually, existing chats can switch later than new ones, and each chat keeps the previous rule until it is reached. The API does not indicate which rule applies to a chat, and it does not recount earlier activity.